The Claude Fable 5 and Claude Mythos 5 system card is published at https://www.anthropic.com/claude-fable-5-mythos-5-system-card. That address is on Anthropic's www.anthropic.com site, and its path names both models. The document found there covers the safety evaluations and deployment decisions for Claude Fable 5 and for Claude Mythos 5, whose model ID on the Claude API is `claude-mythos-5`.